A legal team without a connected e-signature tool can still prepare a document for signing with Anthropic's legal plugin. Claude is directed to produce three things: instructions for signing in a separate document, a version of the document laid out for wet signature or manual e-sign, and a list of every signer with contact details. This unconnected path is defined in the /signature-request skill, published in the anthropics/knowledge-work-plugins repository.